A small business owner who wants a recurring look at cash shortly before each new month begins does not need a dedicated scheduling command, and none exists for this purpose. The ability to repeat is built into the forecasting skill itself, which comes with a monthly preset described as a cash heads-up before the month turns. That skill is cash-flow-snapshot, published by Anthropic in the Small Business plugin within anthropics/knowledge-work-plugins on GitHub.